**Should I defer everything except the search tool?**

*I just enabled tool search on the Claude API and set `defer_loading: true` on all my own tools to save context. Good setup, or am I missing something?*

Two adjustments are recommended. With the tool search tool, a deferred tool (one with `defer_loading: true`) is loaded only after Claude discovers it through a search. Keep your 3–5 most frequently used tools non-deferred, so they are in context from the start.

Second, add a section to your system prompt that describes which categories of tools are available to search. One sentence can do it:

```text
You can search for tools to interact with Slack, GitHub, and Jira.
```

Swap in the services your own catalog covers.